**Q: How widely had AIG rolled out Claude?**

Eight AIG business lines were using Claude as of March 31, 2026, according to Anthropic's case study on the insurer. AIG had expanded Underwriting by AIG Assist, the tool it created with Anthropic to process and analyze data from submissions, to eight lines of business. The rollout was not described as finished at that count: the case study says AIG was continuing to scale Underwriting by AIG Assist across the company. The figure of eight is therefore a snapshot tied to that date.